`/focus` is a Claude Code slash command that gives a pared-down view of a session. That view holds three things: the user's prompt, a one-line summary of the work, and the response. Claude Code 2.1.269 added a spinner tip that suggests `/focus` to users.